**Design note: the outside frameworks that shape MCP project policy**

Two characteristics of the Model Context Protocol (MCP) project connect it to rules that originate outside its own repositories.

**Competitors work together on it.** Participants frequently come from competing organizations. The project's formal name is Model Context Protocol a Series of LF Projects, LLC, and as a result all participants are subject to the LF Projects policies, antitrust policy included. The conduct of meetings and standard-setting discussions is set out in MCP's own Antitrust Policy. As with the project's other standing policies, the reach is everyone who takes part, whether in a meeting, on Discord, or in any repository of the `modelcontextprotocol` GitHub organization.

**Its software is ultimately intended for commercial activities.** This includes the official SDKs. With respect to the EU Cyber Resilience Act (CRA), the project is supported under the Linux Foundation CRA stewardship framework, and the Linux Foundation's CRA guidance for open source projects explains more about what the Act asks of such projects.

The CRA puts the Linux Foundation steward's reports on short deadlines. They start with an early warning within 24 hours, followed by a fuller notification within 72 hours. On the project's side, contact with the steward runs through one person: the Core Maintainer or Lead Maintainer who was notified of the actively exploited vulnerability or severe incident. Where a security advisory exists, it holds two points in time, namely when the project first learned of the problem and when the steward was notified.